**When an MCP server's tools have schemas the API would reject**

If an MCP server offers tools whose input schemas would be rejected by the Anthropic API, Claude Code does not give those tools to Claude. An input schema describes the input that a tool takes. Claude Code reports the omission in one of two ways. One is the message `Claude wasn't given N tools because the Anthropic API would reject their input schemas`. The other appears in the output of the `/mcp` command, where the affected server carries the note `N tools left out`, with the count of withheld tools in place of `N`.